**Automating repetitive tasks with agents that work beside human teams**

Taking repetitive tasks off people so that they can concentrate on strategic, creative work is the purpose of a platform on which businesses build their own AI agents. Those agents are designed to operate alongside human teams. The AI-powered automation platform that offers this is Lindy, a company that runs its agents on Claude and appears among Anthropic's Claude Platform customer case studies.